**Surely the previous release has its own volumes I can wipe?** *We upgraded self-hosted Claude Managed Agents on Docker Compose last week. I want to run `docker compose down -v` in the old release's folder to reclaim space.*

Don't run it. The old folder isn't a separate, retired copy of your deployment. After an upgrade, the old and new Compose directories control one and the same stack, so `docker compose down -v` deletes your database no matter which of the two you're in. The `-v` option is what causes the deletion.

Recovering from a backup would lose everything written after that backup was made. The old archive, images and settings are also worth keeping, because a rollback relies on them.